The single-agent-loop skill in Anthropic's anthropics/single-agent-loop-kit repository sets rules for its check-ins, the points where Claude stops for the person's decision. "A stop means stop": Claude does not start the next piece of work in that turn, not even reading for it. One answer covers one stop. A request that lists several steps does not remove the stops between them unless the person says so in plain words. Anything surprising goes under Found rather than in a summary at the end, and if nobody is there to answer, Claude stops at the check-in.